**Q: Using the old `ui/resourceUri` key on an MCP tool. `_meta` is completely missing in my Agent SDK (TypeScript) app. I assumed I'd at least get an empty object?**

You won't get an empty object. `ui/resourceUri`, the older top-level spelling of `ui.resourceUri`, reaches your application only if it is a string that starts with `ui://` and is at most 4,096 characters. Otherwise Claude Code drops it. When Claude Code is left with no `ui` member and no `ui/resourceUri` string to send, the `tools` entry in `McpServerStatus` has no `_meta` at all.

Check the value's prefix, type and length on the server side, and treat `_meta` as optional in your code. Also confirm that you run Agent SDK v0.3.280 or later and that the `init` system message's `capabilities` array lists `mcp_tool_ui_meta_v1`, since `_meta` depends on both.